Monday is blocked out for deployment at a translation agency, where a developer plans to link the private terminology server to claude.ai. The Claude Enterprise contract is signed, so the plan assumes nothing else stands in the way.

One step is missing. MCP tunnels, which let members use a private Model Context Protocol (MCP) server as a custom connector in claude.ai, work only after the organization has been given access. Anthropic enables them per organization, and nobody at the agency can switch them on in claude.ai.

The single route is a request to the agency's Anthropic account team that includes the organization ID, found under **Organization settings > Organization and access**. Once access is granted, a member with the Owner or Primary Owner role sees **Tunnels** in **Organization settings** and can create the tunnel. Some compliance configurations, such as the HIPAA configuration, rule tunnels out.